The Guide tool is the onboarding tool of the Checkout.com MCP, the integration behind the Checkout.com plugin in the Claude marketplace. It appears in the plugin's tool list under this identifier:

```
developer-documentation___guide
```

According to the listing, a user can ask their AI agent to use the Guide tool to help choose the best integration path. That choice is framed around two things, the user's use case and their tech stack.